**Troubleshooting PDF requests on the Claude Messages API**

*The answers about a document are weak.* Inspect the file itself. Best results come from PDFs with standard fonts and clear, readable text. Turn any sideways or upside-down pages to proper upright orientation before sending.

*A large PDF fails or fills the context window.* Dense PDFs can use up the context window before the page limit is reached, and requests with large PDFs can fail early even through the Files API. Split the document into chunks and send them separately.

*The key information is in a chart.* No separate image upload is required. Claude is given an image of each PDF page, so you can ask directly about charts, diagrams and similar non-text elements, and the response can combine what the words say with what the page shows.

*The app re-encodes the same PDF on every call.* Switch to the Files API, which suits repeat use and avoids base64 encoding overhead. Upload once with the Python SDK and keep the ID:

```python
import anthropic

client = anthropic.Anthropic()
with open("/path/to/document.pdf", "rb") as f:
    file_upload = client.files.upload(file=("document.pdf", f, "application/pdf"))

document_block = {
    "type": "document",
    "source": {"type": "file", "file_id": file_upload.id},
}
```

Pass `document_block` in the user message's `content` for `client.messages.create`, ahead of the `text` block. This fix does not apply on Amazon Bedrock or on Claude Models on Google Cloud (Google managed), which accept only base64 sources. On Microsoft Foundry it requires a Hosted on Anthropic deployment.